A developer building a tool-usage dashboard for a marketing agency spots a gap. Claude looked up a user's past chats in claude.ai, but no matching event was logged.

The dashboard reads Inference hooks, the Claude Enterprise feature that sends requests to an AI security server for a verdict. With **Validate tool calls** on, a `tool_call` event fires before tools run, yet it might omit some of claude.ai's own tools. Examples are tools that:

- list, search for or suggest connectors, plugins or skills
- suggest starting research or turning on web search
- search for other tools
- switch to a larger model
- end the chat
- give Claude the user's local time
- read the user's own past chats and saved memory

Such calls and their results remain in the conversation. The dashboard can find them in that conversation's next `prompt` event, if one follows.